Building the address for a vault credential update through a Google Cloud project means prefixing the normal Claude API path. Start with `https://claude.googleapis.com/v1/projects/$ANTHROPIC_GOOGLE_CLOUD_PROJECT`, add `/locations/global`, then `/workspaces/$ANTHROPIC_GOOGLE_CLOUD_WORKSPACE_ID` and `/invoke`, and finish with `/v1/vaults/$VAULT_ID/credentials/$CREDENTIAL_ID`. The segment `/v1` therefore shows up twice, once before `projects` and once before `vaults`. A POST to the result, with the beta header `anthropic-beta: managed-agents-2026-04-01`, is the Update a Credential call on Google Cloud (Anthropic managed).